One Claude model can carry different identifiers: Claude Opus 4.8 is `claude-opus-4-8` on the Claude API and `global.anthropic.claude-opus-4-8` on Amazon Bedrock (bedrock-runtime). A table of such strings says what to type, but it does not explain how the naming works, or how aliases and pinned snapshots behave. For that explanation, the Claude Platform documentation offers the page titled "Model IDs and versioning" (https://platform.claude.com/docs/en/about-claude/models/model-ids-and-versions).